Halfway through a long database design chat, Priya wonders what would have happened if she had chosen a different schema ten messages back. The tool she uses is her team's own assistant, built on the Python Claude Agent SDK, and her workaround is to copy the early messages into a blank chat so that the original stays as it is.

Her team can replace that habit with forking. In the Claude Agent SDK a session is a stored conversation, and a fork is a branch taken from it. A session can be forked at any point, and the fork can be resumed as a live `query()` call, `query()` being the SDK function that runs the agent. Priya would pick the message to branch from and carry on in the new direction without losing the original conversation.

Forking belongs to the session management functions, which require `claude-agent-sdk` v0.1.51 or later.